Lost conversational context, weak lead qualification and the need for dependable execution of business actions were the three obstacles that stood in Vambe's way before it adopted Claude. Earlier models dropped the thread of a chat, repeated themselves or stumbled over regional phrasing, such as the differences between Mexico City and Buenos Aires. They also lacked the judgment to separate a ready buyer from a browser. Finally, CRM updates, payments and appointment scheduling called for a model that followed complex instructions reliably. The Claude Platform case study on Vambe reports all three.